The chat interface that Jonas designs shows one endless spinner whenever a tool on a Model Context Protocol (MCP) server is slow. Users cannot tell whether the work is still going, waiting on them, or broken, and they keep asking support.

With the MCP Tasks extension, a long-running operation becomes a task that carries status metadata, which Jonas's client reads by polling `tasks/get`. The status takes one of five values:

- `working`: the operation is in progress.
- `input_required`: the server needs input from the client before it continues.
- `completed`: the operation finished.
- `failed`: a JSON-RPC error occurred during execution.
- `cancelled`: the operation was cancelled.

A task can also include a status message describing its progress. Because these messages are optional, his interface should display one when it is present and fall back on the status value when it is not.